`thinking` and `redacted_thinking` blocks already in a conversation become invalid when a new message thread (beta, Claude Messages API) is started with a changed `system` or `tools`. This holds on Claude Fable 5.2, Claude Mythos 5.2, Claude Fable 5.1, Claude Mythos 5.1, Claude Opus 5.6, Claude Opus 5.5, Claude Sonnet 5.6, Claude Sonnet 5.5 and Claude Haiku 5.5. On these models, the create request, which resends the full conversation to open the new thread, can return a 400 when it includes those blocks.